OpenReplay is a plugin listed in the Claude Marketplace, at claude.com/marketplace/plugins/openreplay. Its listing sums up the job in one line: "Query and explore your replays and analytics." The page has an "Add to Claude" button for adding the plugin. The data in question is the user's own OpenReplay data, which covers both user session replays and analytics.